Three colleagues on one legal team have different needs. A new hire has just installed the team's regulation-tracking tool, a senior lawyer has moved to another business unit and wants to set it up again, and a third suspects one of the data connections has stopped answering.

All three use the same skill, `cold-start-interview`, from the `regulatory-legal` plugin in the anthropics/claude-for-legal repository. It is meant for a fresh install, for reconfiguring, and for re-checking which connectors are actually responding. The argument selects the case:

```
/regulatory-legal:cold-start-interview
/regulatory-legal:cold-start-interview --redo
/regulatory-legal:cold-start-interview --check-integrations
```

The new hire runs it with no argument. The lawyer who changed units adds `--redo`, since an already populated configuration is otherwise skipped. The colleague worried about connections adds `--check-integrations`, which tests them without running the interview.